**Installing Claude Code for a team with mixed editors**

Suppose some engineers use JetBrains IDEs while others use VS Code or GitHub Codespaces, and all of them open the same dev container (development container). One installation method covers the whole group, as long as each tool supports the Dev Containers spec. Those on VS Code or Codespaces additionally receive the Claude Code VS Code extension, a piece that the remaining editors disregard. The mechanism that puts Claude Code into the container for all of them is the Claude Code Dev Container Feature.